**Describe the mistake, leave the case text out**

Copying a failed eval case straight into a prompt is a tempting shortcut when tuning a Claude-powered app. The edit should state the failing behavior instead. If several cases show answers that skip a requested step, for example, the prompt addresses skipped steps and omits those cases' wording. The proposal also names the traces where the behavior appeared. Both duties fall to the analyzer, the part of a hill-climbing loop that studies failures.